You can monitor prompt caching from a Claude Code status line on any provider, because Claude Code derives the statistics from cache token counts in API responses. The numbers cover the main conversation only; requests made by subagents aren't counted. On Claude Code v2.1.251 or later, once the main conversation has had its first API response, your script finds these statistics in the `prompt_cache` object of the JSON on stdin.